**Several threads run at once in the new Claude Code projects. Do they share what they learn?**

They do. A redesigned Claude Code project has a shared project memory, and every thread both adds to it and draws from it. Threads are the parallel lines of work that Claude runs after scoping your request, and they open pull requests and run your tests. Anthropic described this shared memory when it announced the beta on September 17, 2026, for select Pro and Max Claude Code users.